# Choosing OAuth options when you add an MCP server to Claude Code

Two questions decide how to add a remote Model Context Protocol (MCP) server that uses OAuth to Claude Code: whether the redirect URI has to be registered in advance, and whether you bring your own client credentials. The flags below apply only to HTTP and SSE servers.

**No pre-registered redirect URI is needed.** Leave the port alone. Claude Code picks a random available port for the OAuth callback, the local address that the browser returns to after login.

**The server needs a registered redirect URI, and Claude Code can register the client itself.** Fix the port so it matches a URI of the form `http://localhost:PORT/callback`. `--callback-port` works alone with dynamic client registration:

```bash
claude mcp add --transport http \
  --callback-port 8080 \
  my-server https://mcp.example.com/mcp
```

The JSON equivalent sets only `callbackPort`:

```bash
claude mcp add-json my-server \
  '{"type":"http","url":"https://mcp.example.com/mcp","oauth":{"callbackPort":8080}}'
```

**You registered an app and received a client ID and a secret.** Pair `--callback-port` with `--client-id` and `--client-secret` on `claude mcp add`. With `claude mcp add-json`, the ID and port belong in the `oauth` object while `--client-secret` stays outside as a separate flag:

```bash
claude mcp add-json my-server \
  '{"type":"http","url":"https://mcp.example.com/mcp","oauth":{"clientId":"your-client-id","callbackPort":8080}}' \
  --client-secret
```

**Your app is a public OAuth client, meaning it has no secret.** Pass `--client-id` and omit `--client-secret`.